**I updated the desktop app this morning and my MCP server's long jobs still don't turn into tasks. What now?**

Check which Claude Code version the app carries. MCP tasks, the long jobs an MCP server runs itself, need Claude Code v2.1.331 or later in the desktop app and in the VS Code extension. On an earlier version, update the app or extension and start a new session. If the latest update still carries an older Claude Code, work in a terminal session until an update brings v2.1.331 or later. Tasks can also be missing in the first session after an update, so start another one. Confirm too that `CLAUDE_CODE_MCP_AUTO_BACKGROUND_MS` isn't `0` and `CLAUDE_CODE_DISABLE_MCP_TASK_BACKGROUND` isn't `1`. If the call still doesn't become a task, use a terminal session.